**When an MCP server needs to ask the user something mid-task**

Partway through a Claude Code task, a connected MCP server may lack a piece of information that it has no way to obtain by itself. The server can ask for structured input, and an interactive dialog then opens in the terminal without any setup by the user. Whatever the user answers is relayed by Claude Code to the server that asked. In the Model Context Protocol, this kind of request is called elicitation.